**Q: The Python MCP server example imports `httpx2` and `pydantic`, but the setup only ran `uv add "mcp[cli]"`. Don't I need to install those two myself?**

No separate install is needed. Both libraries arrive with the `mcp` package, the Python SDK for the Model Context Protocol (MCP). `httpx2` is the HTTP client that the SDK itself depends on, and `pydantic` is the library that the SDK uses for schemas.

After installing `mcp`, these imports from the weather server tutorial, which requires SDK 2.4.0 or higher, are ready to use:

```python
import httpx2
from pydantic import BaseModel, Field
```

Note the exact module name: the import is `httpx2`, with the 2. In the tutorial, `BaseModel` and `Field` define the data that the server's tools return.